A construction-software vendor is downgrading the server for its estimating agents and plans to reuse its current list of allowed hosts. That list includes `mcp.example.com`, a tool that agents reach with per-agent tokens.

Those tokens come from workload authorization grants, a beta feature of self-hosted Claude Managed Agents, set up through `wag` credentials in vaults. For a rollback, the host of each `wag` credential and of each authorization server must stay out of the old release's `mcp` lists and out of `CMA_MCP__ALLOWED_HOSTNAMES`. A restore can remove a `wag` credential, after which sessions call its MCP server with another credential or none.

A server may then fail to start because some other setting still lists those hosts. In that case, remove the hosts from that setting as well, together with any entry that the removal leaves empty.